**I've just found the Wflow plugin in the Claude marketplace. A colleague says it's basically a single invoice-import tool. Is that right?**

No, invoice import is only one of five skills in the Wflow plugin for Claude. The full set is:

- `approval-paths`, for designing and maintaining approval templates in wflow.com
- `audit-trail`, for generating event-history PDFs and attaching them to documents
- `issued-invoices-import`, for bringing in outgoing invoices created in another system
- `missing-recurring-invoices`, for spotting regular received invoices that are absent for a month
- `user-management`, for handling users and roles

Your colleague is probably thinking of `issued-invoices-import`. The plugin as a whole is aimed at wflow.com document approval workflows, and it requires the wflow MCP server.